**I copied my three-action agent lockdown (create, update, archive) over to sessions on Claude Platform on AWS. Same pattern should work, no?**

It leaves a gap. Agents can only be archived, but sessions can be archived or deleted, each under its own IAM action. Blocking every write route under `/v1/sessions` takes four denies:

- `CreateSession` (`POST /v1/sessions`)
- `UpdateSession` (the session itself plus writes to its events, resources and threads)
- `ArchiveSession` (`POST /v1/sessions/{id}/archive`)
- `DeleteSession` (`DELETE /v1/sessions/{id}`)

Your copy is missing `DeleteSession`. One exception remains even with all four in place: a principal that holds `ProcessEnvironmentWork`, the action for self-hosted sandbox workers, can still stop a session running in a self-hosted environment.